How is fallback middleware registered in Java? What does fallback state look like in Ruby? How is the server-side `fallbacks` parameter written in C#? For questions like these about handling refusals with the Claude API, Anthropic supplies runnable answers in each language's own SDK repository on GitHub, with Rust as the only language left out. The programs live in the `examples/` directory and are called the refusal-fallback, or `fallbacks`, examples.